**The `serviceAccountToken` projection for the Anthropic audience**

A `serviceAccountToken` source inside a `projected` volume places a Kubernetes service-account token in an EKS pod. For Workload Identity Federation with the Claude API, it sets `audience: https://api.anthropic.com`, `expirationSeconds: 600` and `path: token`. The Pod spec also names the service account, mounts the volume read-only, and points `ANTHROPIC_IDENTITY_TOKEN_FILE` at the file. The excerpt omits the federation ID variables.

```yaml
spec:
  serviceAccountName: inference-worker
  volumes:
    - name: anthropic-token
      projected:
        sources:
          - serviceAccountToken:
              audience: https://api.anthropic.com
              expirationSeconds: 600
              path: token
  containers:
    - name: app
      image: your-registry/inference-worker:latest
      env:
        - name: ANTHROPIC_IDENTITY_TOKEN_FILE
          value: /var/run/secrets/anthropic.com/token
      volumeMounts:
        - name: anthropic-token
          mountPath: /var/run/secrets/anthropic.com
          readOnly: true
```